Three fixes are on the whiteboard at a company that sells museum audio-guide software, and nobody agrees on which to try. Their Claude account logins fail because the token's signing algorithm isn't the one their login code expects.

For Sign in with Claude (a Beta Service, subject to change), the options have an order. When the `alg` value in the ID token's header, which names the signing algorithm, differs from what the library expects, or when there is no library, take the first approach that fits:

1. Set the library or service to ES256, if it expects RS256 but can verify ES256.
2. Switch the app to RS256 in the Claude Console, if the library or service can't verify ES256.
3. Verify the signature yourself, if no library selects the key for you.

The museum team's library can verify ES256, so they stop at the first option.